The change log at an event-photography service records each adjustment to its captioning workspace's caps. After one cleanup, the logged result was an entry with `"limits": []`, while a follow-up listing still showed the old custom values.

Both observations fit how the Rate Limits API responds to `POST /v1/organizations/workspaces/{workspace_id}/rate_limits/{rate_limit_id}`. The response is a `workspace_rate_limit` entry, shaped like one item in the workspace list endpoint's `data`. Its `limits` holds only the overrides left on that group after the change. A cleared limiter type is absent, and an empty array means no override remains, so the workspace inherits the organization's limits for that group.

The update response includes the request's changes even when a list request made right afterward doesn't show them yet, so the log should record that response. Enforcement comes within about an hour. Claude Platform on AWS doesn't offer setting workspace limits.